**When a turn ends even though the `Stop` hook still fails**

Eight is the number of back-to-back blocks that Claude Code accepts from a `Stop` hook, the hook that runs each time Claude tries to finish. If those eight blocked stops have no tool call between them, the following block is overridden and the turn ends, even though your check, such as a typecheck, hasn't passed. To allow more consecutive blocks than that, set `CLAUDE_CODE_STOP_HOOK_BLOCK_CAP`.